**HIPAA readiness and CMEK in a Claude Enterprise domain claim**

HIPAA readiness and customer-managed encryption keys (CMEK) each remove an option from a Claude Enterprise domain claim, the process that closes personal accounts on a company's email domain. When the organization has turned on either one, "Bring what you can," which moves personal data into the workspace, isn't available, and the user can only start fresh. Anyone who wants a copy should export their data before the deadline. The export leaves out copies of artifacts and the original uploaded files. Subscription cancellation and refunds follow the same rules as in any other claim.